**Searching a handful of notes by meaning in Python**

Given a short list of notes and one question, a few lines with Voyage AI's `voyage-4` model select the closest note. Embed the notes as documents, embed the question as a one-item list, score each note with a dot product, and keep the top scorer.

```python
import numpy as np
import voyageai

vo = voyageai.Client()
documents = ["Water the ferns weekly.", "The offsite is in March.", "Renew the domain name."]
query = "When is the team trip?"

doc_embds = vo.embed(documents, model="voyage-4", input_type="document").embeddings
query_embd = vo.embed([query], model="voyage-4", input_type="query").embeddings[0]
similarities = np.dot(doc_embds, query_embd)
best = documents[np.argmax(similarities)]
```

This procedure is called nearest neighbor search.